To let an agent report shipping progress, a refurbished-laptop seller planned to give it a shell and the order system's key. The developer hesitated, since any stranger can open a ticket.

A narrow custom tool on Claude Managed Agents (beta) removes the need for both. The application runs the tool and holds the API key, so the agent reaches the order API with neither `bash` nor a credential. The Python entry for the `tools` array:

```python
lookup_order = {
    "type": "custom",
    "name": "lookup_order",
    "description": "Look up one order by its ID. Returns the status, the items, and the delivery date.",
    "input_schema": {
        "type": "object",
        "properties": {
            "order_id": {"type": "string", "description": "The order ID from the ticket"},
        },
        "required": ["order_id"],
    },
}
```

It can stay on `always_allow`, the custom tool default, because it only reads and the application checks each call, for example that the order belongs to the ticket's sender.